**My model has a 1M-token window, yet `raw_max_tokens` in the context report says 200K. Isn't that field just the model's maximum context?**

Not always. In the TypeScript Agent SDK's `SDKContextUsage`, the structured `/context` report, `raw_max_tokens` is the window that Claude Code measures `total_tokens` (its estimate of tokens in use) against. That window is the model's context window unless a lower auto-compact window applies, in which case the field reports the lower one. Two examples of such a window are one you set yourself and the 200K boundary that Claude Code applies to some models with a 1M-token window. The second case fits the number you're seeing.